Timing decides where to install a Go module in a Claude Managed Agents (beta) environment with `limited` networking. A module whose host is absent from Anthropic's well-known public list depends on a command such as `go env -w GOPRIVATE=go.example.com` or `go env -w GONOSUMDB=go.example.com`, both meant only for trusted hosts. The agent runs these commands inside a session, and preinstalled Go modules are put in place earlier than that. The working order is to start the session, set the value, and then fetch the module, leaving it out of the environment's `packages` field.